**Reporting MCP progress when the total is unknown**

Not knowing how much work remains does not prevent progress reporting in the Model Context Protocol (MCP), version 2026-07-28. The sender of `notifications/progress` should still raise its running figure each time the work advances, and that figure goes in the required `progress` field. When the number of items to process (or the total progress required) is known, it can go in the optional `total`. A description of the current progress fits in the optional `message`. These params omit `total`:

```json
{
  "progressToken": "oivaizmir",
  "progress": 50,
  "message": "Reticulating splines..."
}
```